A developer who maintains an insurance-quote assistant wants to cut response times. She lowers a setting, tries three questions by hand, sees quicker replies and is about to deploy.

Her assistant uses adaptive thinking on the Claude API, which means that Claude chooses per request whether to reason and how much. A change to how that is steered, whether a new effort level or new prompt wording, should be measured before it ships. She runs one set of requests twice, once with the change and once without, and compares four things:

* how often Claude thinks
* output tokens
* latency
* answer quality

Quality belongs on the list because asking for less thinking can hurt tasks that need reasoning. The response field `usage.output_tokens_details.thinking_tokens` shows how much Claude thought on each request.